Most conversations in a wine shop's pairing assistant work, but the ones where a clerk marks a bottle as sold out fail. The TypeScript server's log shows a 400 from the Claude API: `role 'system' is not supported on this model`.

The stock update is being added to the conversation like this:

```typescript
{ role: "system", content: "The house Rioja is sold out." }
```

An entry with `role: "system"` inside the `messages` array is a mid-conversation system message, a way to pass operator instructions partway through a chat. The feature is limited to certain models. This particular error says two things together: `messages` holds such an entry, and the model named in `model` does not accept it. To keep sending stock updates this way, the request needs a model that supports mid-conversation system messages. No beta header is involved; the call is the regular `client.messages.create`.